A podcast search tool stores each episode as a series of speaker turns. The developer wants every claim in a summary tied to a particular turn, and splitting by sentence ignores those boundaries.

Claude API citations offer the custom content document type for this. It is best for lists, transcripts, special formatting, and more granular citations. Plain text and PDF documents are chunked by sentence, but custom content gets no additional chunking: each text block supplied is one chunk, the smallest unit Claude can cite.

```json
{
  "type": "document",
  "source": {
    "type": "content",
    "content": [
      {"type": "text", "text": "Host: Welcome back."},
      {"type": "text", "text": "Guest: Glad to be here."}
    ]
  },
  "citations": {"enabled": true}
}
```

Citations use 0-indexed block indices, so the host's turn is block 0 and the guest's is block 1.